Marisol manages inventory for a chain of garden centers and works in Anthropic's desktop app. Her colleague Devin, the company's only engineer, works in Claude Code. Both need help pulling numbers, charting them and finding patterns, and they would rather not adopt two separate tools.

The Data Analyst plugin, named `data` in Anthropic's GitHub repository anthropics/knowledge-work-plugins, fits both of them. It is primarily designed for Cowork, Anthropic's agentic desktop application, and it also works in Claude Code. Its scope is SQL queries, data exploration, visualization, dashboards and insight generation. Devin wonders whether the company's particular database rules it out. According to the plugin's README, it works with any data warehouse, any SQL dialect and any analytics stack, so Marisol can use it in Cowork while Devin uses it in Claude Code.